A community radio volunteer who also codes wants recorded segments to be heard in an online listeners' meeting as if someone were speaking. He needs to know what class to write for his Windows program.

In the Zoom Meeting SDK for Windows, that class is a virtual microphone, and it implements `IZoomSDKVirtualAudioMicEvent`. The send-raw-data example in the Zoom plugin for Claude (anthropics/knowledge-work-plugins) opens it like this:

```cpp
#include <rawdata/rawdata_audio_helper_interface.h>

class ZoomSDKVirtualAudioMic : public IZoomSDKVirtualAudioMicEvent {
```

Four callbacks follow, each called by the SDK. `onMicInitialize(IZoomSDKAudioRawDataSender* pSender)` supplies the sender, which the class stores with `audio_sender_ = pSender;` to send audio later. `onMicStartSend` means the SDK is ready for audio, and `onMicStopSend` means sending should stop. In `onMicUninitialized` the example sets the stored sender to `nullptr`.